The CLA Assistant workflow checks pull requests made to anthropics/claude-code-playground, the GitHub repository where the Anthropic DevRel team shares Claude Code setups, skills and demos. It asks each contributor to sign the Contributor License Agreement, which is kept in the repository as `CLA.md`. Anthropic staff are not exempt: their pull requests go through the same check as anyone else's.